`BetaManagedAgentsFileResourceParams`, found in `com.anthropic.models.beta.sessions` of the Anthropic Java SDK, describes an uploaded file to mount into a Managed Agents session. Its builder takes `.fileId(...)`, the ID returned by the upload, and `.mountPath(...)`, the path for the mount. Passing it to `.addResource(...)` on `SessionCreateParams.builder()` mounts the file as part of session creation. Below, `agent`, `environment` and `file` were created earlier.

```java
var session = client.beta().sessions().create(SessionCreateParams.builder()
    .agent(agent.id())
    .environmentId(environment.id())
    .asyncTools(BetaManagedAgentsSessionAsyncToolsEnabledParams.builder().build())
    .addResource(BetaManagedAgentsFileResourceParams.builder()
        .fileId(file.id())
        .mountPath("/data.csv")
        .build())
    .build());
```